**Can people log in to my web app with their Claude account, and is it safe to ship?**

*I'd like a button that lets users sign in with Claude. Does that exist, and can I launch on it next month?*

It exists. Sign in with Claude lets your application sign users in with their Claude account, with `auth.claude.com` handling the sign-in and approval. Be careful about the launch, though. The feature is a Beta Service, meaning prerelease software provided under your agreement with Anthropic, such as the Commercial Terms of Service, and the Service Specific Terms. Endpoints, parameters and behavior can change while the beta runs, and Anthropic warns that it might not be suitable for production use. Factor that into your decision before you depend on it for a launch.